Two hundred lines of bookkeeping code sit in a furniture retailer's product-listing agent. They try to work out, after each step, exactly how many tokens `claude-opus-5-6` believes it has left, so that the allowance can be kept as tight as possible.

With task budgets, that code can go. A task budget is an advisory token allowance for a full agentic loop, available in beta with the header `task-budgets-2026-03-13`. The server injects a countdown that only Claude sees. The recommended approach is to set a generous budget and let the model self-regulate against the countdown, without mirroring it client-side.

```json
"output_config": {
  "task_budget": {"type": "tokens", "total": 64000}
}
```

Mirroring is unreliable because the countdown ignores tokens resent between requests. Decrementing the optional `remaining` field while resending full history also under-reports the budget, which makes Claude finish earlier than the budget allows.